**Q:** When I leave a comment for Claude on a design in Claude Desktop on third-party (3P), which conversation does it land in?

**A:** You send a comment on a design or deck to Claude with **Send to Claude** or by writing `@claude`. It goes to the chat or task that the design or deck was last open beside. Failing that, it goes to the chat or task that made it. If neither is available, a comment sent from the design's or deck's own page starts a new task, unless the Claude tab is off.

In version 20.3155.0 or later, a comment sent while the design or deck is open beside a Code session goes to that Code session.